**Worked example: floor-plan images and a rent ledger in a Claude API property assistant**

A property manager's assistant sends Claude two bulky inputs with each question: a scanned floor plan and a rent ledger of several thousand rows pasted in as text. The two inputs call for different fixes.

*The floor plan.* The Claude API tokenizes vision inputs, both images and PDFs, by pixel area, at roughly one token per 28×28 patch. A patch covers 784 pixels, so the estimate is simple division:

```
1280 × 720 = 921,600 pixels  →  921,600 / 784 ≈ 1,176 tokens
 640 × 360 = 230,400 pixels  →  230,400 / 784 ≈   294 tokens
```

A mostly white plan with a few thin lines costs the same as a detailed photograph of equal dimensions, because resolution sets the price and information content does not. The team resizes each scan before sending it, choosing the resolution the task needs. They start from 1280×720, a safe default that caps an image near 1,200 tokens. This is the current formula, and it should be verified against the Vision docs.

*The ledger.* Users ask things like "Which units paid late twice this quarter?", which requires computation. The team stops inlining the table and pairs the Files API with code execution: the ledger is mounted as a file, Claude computes over it in the sandbox, and only the list of units enters the context.

*Two entries on the other side of the account.* Sandbox container time bills hourly beyond a free allowance, so the team sets that charge against the input tokens saved. They also leave the sandbox out of requests where nothing has to be extracted or computed, since the round-trip would only add tokens there.